After a month of using Claude for routine paperwork, the owner of a small travel agency notices that she finishes her admin earlier than before. She is unsure whether that counts as success, because the spare time seems to vanish into more email.

The Claude Academy course "AI Fluency for small businesses" offers a standard for judging this. One of the key takeaways of its first lesson is that every efficiency gain should translate to better customer service and more time for high-value work. Under that standard, the agency owner looks past the time saved and checks where it went. She asks whether her clients are being served better and whether she now spends more of her week on work of high value, which for her agency might be planning complicated trips or talking with repeat customers.